**Q: Where do I find the list of tools that work with Claude, and what do I actually click? I recall something about a "Connect" button for signing in and a different button for desktop add-ons.**

You recall it correctly. According to Anthropic's July 14, 2025 announcement, its directory of recommended tools for Claude is at claude.ai/directory. Clicking "Connect" authenticates you with the tool, while desktop extensions use an "Install" button. After that step, Claude gains access to your work context. Anthropic also pointed to a second place to look: featured tools can be browsed at anthropic.com/partners/mcp.